"Jam", "stuck", "froze" and "locked" flag a machine under narrower conditions than "seized" does in the Claude for Manufacturing plugin. They need an open repair order, an open stop, or a stop lasting an hour or more. "Crash" and "locked up" work under those conditions too, and on orders and diagnoses besides. "Seized" counts on any stop, maintenance order or diagnosis record, and it is the only word looked for in bare part numbers and in line, cell, site, customer or product columns. The engine `pulse_compute.py` applies these rules to build the morning-plant-pulse lockout list.